Reducing bias is the reason Mentimeter gives for keeping audience responses private in a presentation; the alternative is to let everyone see them. A presenter picks between these two settings after editing and rearranging the slides, which can be done as often as wanted. Both the editing and the visibility choice are features of Menti, the Mentimeter plugin in the Claude marketplace.